**Can I reconcile our books from the Claude Tag category shares?**

*I was planning to take the shares on the analytics page, multiply by our total, and book those amounts. Any problem with that?*

Yes: the shares are approximate. At `claude.ai/analytics/claude-tag`, each billed category of Claude Tag work (Engaged, Proactive and Scheduled) is shown as its share of channel spend over the period you pick. The fourth category, Monitoring, is Claude reading its channels, and it shows as not billed.

Those shares are good for seeing which kind of work drives spend, such as whether scheduled work outweighs threads people started. When you need exact amounts, take them from your invoice.